**Do I have to hand my Claude LLM object to every LlamaIndex index and query engine I build? That seems repetitive.**

The Claude Cookbook SubQuestionQueryEngine recipe (March 1, 2024) doesn't. It configures LlamaIndex once, in Python, through the `Settings` object:

```python
from llama_index.core import Settings

Settings.llm = llm
Settings.embed_model = embed_model
Settings.chunk_size = 512
```

Here `llm` is `Anthropic(model="claude-opus-5-5")`, meaning Claude Opus 5.5, and `embed_model` is a `HuggingFaceEmbedding` using `BAAI/bge-base-en-v1.5`. The chunk size is set to 512. After that, the recipe calls `VectorStoreIndex.from_documents(...)`, `as_query_engine(...)` and `SubQuestionQueryEngine.from_defaults(...)` without supplying an LLM or an embedding model to any of them.